**Q: I'm new to MCP. Why did a protocol need icons at all? It seems cosmetic.**

The need came from client interfaces. When the Model Context Protocol proposal SEP-973 was created on 2025-07-15, implementations exposed only namespaced metadata, which forced clients to show generic labels with no visual cues. The proposal named two benefits. One is visual affordance: an icon makes it immediately clear which tool or resource source is in use, for example when a tool appears in a slash command interface and the user wants to see which server or client provides it. The other is discoverability: the `websiteUrl` field, a link to documentation, lets a client send users to more information with a single click.